"Async multi-agent orchestration" is a recipe in the Agent Patterns part of the Claude Cookbook, published on June 8, 2026. It demonstrates two ways of coordinating several Claude agents at once. The first is a fixed N-agent team, in which a set number of agents message each other as peers through a shared hub. The second is async subagents, which are spawned dynamically. These two patterns are the ones behind the multi-agent results in the Claude Opus 4.8 system card. The recipe is written in Python and reduces both patterns to their messaging and lifecycle mechanics.